A student writing his first agent for a sports statistics site is unsure when the loop should stop, what to record before running tools, and how to count the tokens a whole run consumes.

The Claude Cookbook tutorial on Programmatic Tool Calling (PTC), published November 24, 2025, offers a Python pattern. PTC lets Claude write code that calls tools in the code execution environment, through the Claude API's beta messages API. After each response, the loop adds input and output tokens and branches on `response.stop_reason`:

```python
total_tokens += response.usage.input_tokens + response.usage.output_tokens

if response.stop_reason == "end_turn":
    final_response = next(
        (block.text for block in response.content if isinstance(block, BetaTextBlock)),
        None,
    )

if response.stop_reason == "tool_use":
    messages.append({"role": "assistant", "content": response.content})
```

On `"end_turn"` the function returns the first `BetaTextBlock` text. On `"tool_use"` the assistant's response joins `messages` before the tool calls are processed.